**A tab-by-tab tour of a finished Linked billing app**

Open your app from the OAuth apps page of the Claude Console and compare it with this description. It applies to Linked billing, a Claude Platform beta where customers cover your product's Claude usage through their own Claude organization.

**Top of the page.** No warning says that the app can't authenticate.

**Client authentication tab.** Four items should be displayed:

- *Identity provider and Expected audience.* These belong to client authentication, which proves to `auth.claude.com` that a request comes from your app.
- *Operator service account.* This account was selected under **Operator service account** and saved, and it must not be the operator of any other app. It calls the Claude API through its own federation rule, which is configured apart from client authentication. If that rule's audience was left blank, it usually differs from the **Expected audience** shown here, and your back end then needs two JWTs.
- *Default workspace.* It sits beneath the operator, labeled **Default workspace for platform auth mode OAuth tokens**. If you can't find the setting, save an operator service account first, since it appears only after that. A valid choice is not archived and has the service account as a member. The built-in workspace called **Default** always qualifies, as all service accounts are members of it.

**Permissions tab.** Under **Billing**, `billing:attribution` is turned on. This is the scope that lets the app bill your customers. If you chose to receive refresh tokens, **Offline access** is on as well. When you bill only with the operator's own credential, seeing it off is correct.